The Melio plugin for Claude gives users two ways to get bill information into their Melio account. One is to upload vendor invoices, as PDFs or as images, in order to create bills from them. The other is to add and update bills and vendors directly in the conversation with Claude. The plugin is listed on the Claude marketplace.